**CLAUDE.md in Claude Code**

CLAUDE.md is the file where a Claude Code user stores project context, conventions, and instructions. Its content loads at session start and stays in every request, so Claude sees it as persistent context. A typical entry is an "always do X" rule, for example:

```markdown
Use pnpm, not npm. Run tests before committing.
```

Keep the file under 200 lines and move reference material into skills, which load on demand. For people new to Claude Code, CLAUDE.md is the recommended first extension, with others added as specific needs come up.